**Writing narrow git allow rules for Claude Code**

To allow git commands without also approving options slipped in ahead of the subcommand, keep wildcards behind the subcommand or leave them out. `Bash(git status *)` is the narrow form of `Bash(git -C * status *)`, and `Bash(git checkout main)` spells out a value where `Bash(git * main)` had a `*`. Each subcommand you permit gets a rule of its own. These rewrites are the remedy for Claude Code's "has a wildcard before the rest of the command" warning.